**What the Claude API leaves to developers during async calls**

The Claude API has no way to prevent one particular mix-up with async tools, which are tools whose results can appear much later in the conversation than their calls. While such a call is running, text inside another tool's output can resemble the awaited result, and Claude sometimes takes it for the real one. Developers have to plan for this in their application's design. For risky steps such as a payment or a deploy, the main safeguard is the application's own code, which enforces any required approval or check.